Developers shipping more and better code with agents, non-technical roles taking a larger part in creating software, and organisations gaining governance and clarity on return on investment: these were forecasts Vladislav Tankov made in an August 2026 Anthropic interview. Assuming that LLM providers' models keep improving, he put the emphasis on a "cockpit," meaning a space for agents and people to work together while people manage the development process. Building a next generation of products across the agentic software development lifecycle to power it is the opportunity he described for JetBrains.